Code generation, tool-heavy workflows and agentic coding on Claude Sonnet 4.6 share one recommended setting with most other applications, the one that best balances speed, cost and performance. A request does not get that setting automatically. With no token-spending level specified, Claude Sonnet 4.6 runs at `high`, which is why stating the level explicitly is advised to avoid latency surprises. The value to state is `medium` effort, supplied through `output_config.effort` in the Messages API.